**A chat product that needs hard turns and easy turns**

Some turns in a support chat call for more effort than others, and rewriting the top-level `output_config.effort` on each request looks like the obvious fix. That approach risks losing some or all of the cached prompt. With Claude Fable 5.1 there is a second drawback: the prior replies reflect the old level, the model leans toward matching them, and the new value steers it less dependably. The better tool is per-message effort (Claude API, beta, select models), where a `system` message carries the new level and the top-level value stays fixed.